CRED's adoption of Claude turned on two inflection points, according to Anthropic's customer story on the Indian fintech company. The release of Claude Sonnet 3.7 came first and significantly improved instruction handling and reasoning capabilities. The launch of Claude Sonnet 4.0 followed and delivered the performance CRED needed. The team said, "With Claude Sonnet 4.0's enhanced ability to follow instructions and act with precision, we've seen both broader adoption and deeper usage."